A farm-equipment dealer's parts-lookup agent is moving to Amazon Bedrock. The migration checklist, copied from the Claude API version, says to send `agent-memory-2026-07-22` when managing the agent's saved customer notes and to check the sandbox for the notes folder. Both items need rewriting.

The saved notes are a memory store, the Claude Managed Agents feature that keeps text documents across sessions. It is in beta on Amazon Bedrock and differs there in three ways.

First, memory store requests use the `managed-agents-2026-04-01` beta header, the one that session endpoints use, and `agent-memory-2026-07-22` must not be sent. Second, no directory is mounted in the sandbox; the agent reaches a store through memory tools that the service runs. Third, setup follows AWS's documentation.

The corrected checklist drops the memory-specific header and the folder check, and points the team to AWS's setup instructions.